A first meeting on 2025-12-17 and an initial charter on 2026-05-21 are two dates in the history of one Model Context Protocol (MCP) community group. The meeting came first and the charter followed the next year. The group with this timeline oversees the official extension for interactive user interfaces over MCP, and it is called the MCP Apps Working Group.